`disable_parallel_tool_use`, a flag inside the Claude API's `tool_choice` object, still works on models that reject forced tool use, such as Claude Opus 5.6 and Claude Fable 5.1. Combined with `auto`, it means at most one tool call, so zero calls remain possible:

```json
{
  "tool_choice": {"type": "auto", "disable_parallel_tool_use": true}
}
```

The "exactly one call" combination, made by pairing the flag with `any` or `tool`, is gone on these models.